**We manage laptops with MDM. For the beta that installs Claude artifacts as apps, does our device policy override the org settings, or the other way around?**

Neither one wins automatically. Installing artifacts as apps (beta) can be controlled in two places: organization settings, found in Organization settings > Artifacts on Claude Team and Enterprise plans, and device policy (MDM). Where the two differ, the stricter one applies.

For example, if organization settings allow installing artifacts as apps but your device policy turns it off, it's off on those computers. If device policy doesn't restrict it but the organization setting is off, it's also off while your organization is selected in Claude.